top-shops-in-category is a skill in Competitor Shop Tracker for Etsy, a Claude marketplace plugin for tracking competitor shops. It shows the leading Etsy shops of a category, judged by sales, reviews or listings. Its description calls for using it when a seller asks who sells most in a category, or wants the top Etsy shops or best sellers in a niche.